A friend told Samir, who owns a bike shop, that pay earned in one month but paid in the next ought to be split between the two. He has never done that and asks Claude whether to start.

The practice is accruing wages. The Books Sync reference of the payroll-prep skill in Anthropic's small-business plugin says that if the owner accrues wages at month end, the portion of the pay period worked in the prior month gets an accrual entry and a reversal.

The skill tells Claude to ask once whether the owner accrues and to remember the answer. It notes that most small businesses do not, and that adding accruals to books that have never had them makes the year harder to close, not easier. Samir's books fall in that group. The plugin's README states that it does not provide financial or tax advice.